`CLAUDE_CODE_SYNC_SKILLS=1` tells Claude Code to download the skills enabled for your claude.ai account, which requires claude.ai authentication, and it has an extra effect in non-interactive `-p` runs. On a machine that hasn't synced skills before, such a run also waits for the skill list. The wait lasts up to `CLAUDE_CODE_SYNC_SKILLS_WAIT_TIMEOUT_MS`, a value in milliseconds that defaults to 5000.

```bash
export CLAUDE_CODE_SYNC_SKILLS=1
export CLAUDE_CODE_SYNC_SKILLS_WAIT_TIMEOUT_MS=10000
```